**Moving a full session history out of Claude Desktop**

A market researcher on a third-party (3P) deployment of Claude Desktop wants to take months of sessions to a new laptop. She remembers an earlier export that held only recent work.

Session export in Settings > Import & export fits the job. For 3P deployments, Claude Desktop v2.42304.0 (2026-10-15) changed that export to cover everything by default instead of the last 30 days, and to list what the file includes and what it leaves out. The import of a Claude Desktop export file was also changed to start on everything. She should read the list before relying on the file.

One Cowork change in the same release affected a related screen. For organizations under the HIPAA restriction, Settings › Import stopped offering the third-party app's local MCP (Model Context Protocol) servers.